**Comparison: three skills in Attribution PPC & Organic - Automations.app**

Attribution PPC & Organic - Automations.app can be added to Claude from its listing at claude.com/marketplace/plugins. Among its 16 read-only skills are three that differ in the question they answer and in what they do with the data. PPC means pay-per-click advertising, and GA4 is Google Analytics 4.

| Skill | Primary task it is for | Main action |
|---|---|---|
| `attribution-ads-ga4` | Google Ads versus GA4 | Compares |
| `attribution-brand-cannibalization` | Brand PPC and organic overlap | Separates |
| `attribution-budget-decisions` | Paid and organic investment recommendations | Translates into a plan |

The comparison made by `attribution-ads-ga4` runs over a named set of items. These are conversion action, event, counting method, the columns for interaction date and conversion date, attribution eligibility and modeled inclusion.

Search intent is what `attribution-brand-cannibalization` divides, with brand paid intent on one side and organic intent on the other. The listing names two inputs for it, approved query classification and aggregated keyword reports, and says that unknown query buckets are preserved.

A separation of another kind appears in `attribution-budget-decisions`. That skill starts from observed performance and produces a bounded plan, and it distinguishes observed averages from incremental projections as it does so.

Across all 16 skills, the plugin's stated scope is paid and organic acquisition, attribution models, tracking QA, reporting reconciliation, incrementality and channel investment.